A senior advisor has a household review on Thursday. Beforehand she wants to check rates, handle a few client invitations and read portfolio reports alongside what the CRM shows. Her firm uses both Flourish and Orion, and each has a connector in Claude for Financial Advisors, Anthropic's suite that lets Claude access the providers advisors rely on. The Flourish connector links Claude to financial advisors' books of business, so they can work with client information, check rates, manage invitations and prepare for client meetings, all within Claude. The Orion connector brings portfolio reporting and Redtail CRM insights into Claude for household reviews, opportunity analysis, meeting prep and follow-up. She would use Flourish for the rates and invitations, and Orion for the reporting and Redtail insights.